**Reference Card: Tools in the Netlify Plugin for Claude**

The Netlify plugin listed in the Claude marketplace provides six tools. Every name begins with the prefix `netlify-`, and five of the six end in `-services`. The exception is `netlify-coding-rules`.

| # | Tool name |
|---|---|
| 1 | `netlify-coding-rules` |
| 2 | `netlify-user-services` |
| 3 | `netlify-deploy-services` |
| 4 | `netlify-team-services` |
| 5 | `netlify-project-services` |
| 6 | `netlify-extension-services` |

The middle words of the five service tools are user, deploy, team, project and extension, in the order the listing gives them.

**What the plugin is for.** These six tools belong to a plugin whose stated purpose is to create, deploy, manage and secure websites on Netlify. The plugin's marketplace page is claude.com/marketplace/plugins/netlify, and it includes an "Add to Claude" option.

**What the listing promises.** According to the listing, the plugin puts the full power of the Netlify platform within reach of the user's AI agent.

For quick recall, the set can be remembered as one coding-rules tool plus five service tools covering the words user, deploy, team, project and extension.